A product manager for an online trivia game wants each player's video placed in its own corner of a game board, with the controls redesigned to match. Her team started from a ready-made call interface and asks whether its pieces can be pulled apart and rearranged.

That interface is the Zoom Video SDK UI Toolkit. The partner-built Zoom plugin for Claude, in the anthropics/knowledge-work-plugins repository, answers the request on its UI Toolkit troubleshooting page under the heading "I Need Granular UI Components". According to the page, the UI Toolkit is optimized for fast, prebuilt UI. It is not meant to expose every internal tile or control as a first-class primitive, meaning a separate building block a developer can use directly.

For a fully custom layout like the game board, the page's fix is to use the raw Zoom Video SDK and build the UI in-house.